# Worked Example: One Claude for Healthcare Install, Five Tasks

Suppose a team at a health plan has five jobs on its list. The team installs Claude for Healthcare, the plugin in the repository anthropics/healthcare, with two commands in this order:

```bash
/plugin marketplace add anthropics/healthcare
/plugin install healthcare@healthcare
```

Each job then maps to a skill, a procedure that Claude reads.

1. **Getting text out of files.** The team has a PDF and a DOCX file. The doc-extract skill extracts plain text from either format, and it also accepts XLSX, PPTX, RTF and plain text/markdown/HTML.
2. **Structuring clinical notes.** For structured data from notes, the match is clinical-note-extract, which provides span-level provenance and null-safety.
3. **Reviewing prior authorization (PA) requests.** Payer review of these requests is what prior-auth automates.
4. **Answering a contract question.** One question has to be checked against many agreements. The contracts skill works across a corpus of contract documents and answers with verified citations.
5. **Screening claims.** The plan's program-integrity team has a Medicare/Medicaid claims corpus. With fraud-detection, the corpus is screened for fraud, waste and abuse, and the result is ranked, fully cited investigation referrals for that team or an SIU (special investigations unit).

A pharma team would run the same two commands and reach for a different skill in the same plugin: clinical-trial-protocol, which generates clinical trial protocols for medical devices or drugs.